`group.organization_id` is a field in the Claude API's Get Cost By Dimension response (`GET /v1/organizations/analytics/cost`, in beta). On a parent organization's report across its children, it holds the UUID of the child organization that the row's usage belongs to, such as `12345678-1234-5678-1234-567812345678`. It is null unless `organization_id` is in `group_by[]`. Child organizations with HIPAA readiness enabled are left out of a parent's report.